Callum's shift at the help desk ends while Claude is halfway through investigating a printer fleet problem in a Slack thread. He starts writing a long handoff so that Nadia, on the evening shift, can open a fresh message and explain everything to Claude again.

He can skip the rewrite. In Claude Tag, the second generation of the Claude app in Slack, a session is the unit of work behind one conversation, and each Slack thread binds to one persistent session. That session is shared: anyone in the channel can continue it by replying in the thread. Nadia simply replies in Callum's thread and carries on the same session. A different thread would bind to its own session, so the existing thread is where she should write. The earlier, now retired Claude in Slack worked differently and spawned a session per request.